**What `ant apply` can and can't manage**

`ant apply` (`ant` CLI 1.30.0 or later) manages only the Claude API resources recorded in its lockfile, `claude-lock.json`. It can't adopt a resource created in the Claude Console or with `ant beta:agents create`, and applying a file that describes an existing agent creates a second agent. A download made with the Console's **Export as code** includes its own `claude-lock.json`, so applying it updates the resources you built in the Console.